An organization that already has 400 or more Claude Tag Bundles cannot add another through Anthropic's beta organization API, because the creation request returns 400. A Bundle is the resource that holds Plugins, repository access, credentials and domains. When creation succeeds, the new Bundle has no grants and no attachments. The endpoint with this behavior is Create Bundle, called as `POST /v1/organizations/claude_tag/bundles`.